**What stops the MCP maintainers from removing a deprecated feature when the thing I was told to migrate to is no longer a safe bet?**

SEP-2596, the Model Context Protocol's feature lifecycle and deprecation policy (created 2026-04-17), builds in a check for this. Before the Core Maintainers remove a Deprecated feature, they MUST confirm that the migration target named in its deprecation SEP is still Active. Active is one of the policy's three feature states, alongside Deprecated and Removed.

The check applies only when a target exists. A deprecation SEP may state explicitly that no migration path is required, and then there is nothing to confirm. Where a replacement was named, it had to be Active in the revision where the deprecation took effect, and it is verified again before removal.